An inventory of which scheduled tasks exist in an organization, or a history of who created, edited, or deleted them, cannot be assembled from a listing call or from Activity Feed events. The Compliance API provides neither for Cowork scheduled tasks or Claude Code cloud scheduled tasks. Integrations should also account for a user deleting a task, because that action deletes the sessions started by the task's runs as well.